**Q: Added the Kubernetes MCP Server. How do I know it's connected, and what if it errors?**

Ask Claude to list your pods or to create a test deployment. The Kubernetes MCP Server's listing in the Claude plugin marketplace suggests either request as a way to verify the connection to your cluster.

If you get errors, the listing's advice is to open a standard terminal and run:

```
kubectl get pods
```

The purpose of that command is to see whether you can connect to your cluster without credentials issues. The check is relevant because the server manages the cluster through kubectl, the Kubernetes command-line tool, and automatically connects to your current kubectl context.